When a beta Admin API request to sign a Claude Enterprise member out everywhere halts before finishing, the audit log has no trace of it. The place to look is the Compliance API's Activity Feed, where the interrupted attempt has `completed` equal to `false`. That feed is also where to learn how many sessions and trusted devices a sign-out ended, provided the organization has the Compliance API.